Rotating an API key, working with Cloud capacity/APS, and creating, reading, updating or deleting namespaces are administrative tasks on a running Temporal environment. The Temporal plugin for Claude handles them, along with diagnosis, through the command-line tools `temporal` and `tcld` rather than through SDK code. Both Temporal Cloud and self-hosted Temporal Server are covered, and the skill responsible is `temporal-ops`.